Idle timeouts deserve generous settings for Claude API structured outputs, the feature that holds replies and tool inputs to JSON schemas. Streams deliver larger pieces, and a long pause can leave 30 seconds between pings. Separately, the first request with a new schema pays a one-time compilation cost, while later requests with the same schema draw on a 24-hour cache. Claude Opus 5.6 and Claude Sonnet 5.6 can compile a JSON output schema again on a later request.